**Q: A colleague told me that doc-extract can jumble side-by-side table columns, so a number might look like it belongs to the wrong option. Is that a known issue?**

Your colleague is right, and the doc-extract skill in Anthropic's Claude for Healthcare plugin warns about it. Tables with multiple value columns, such as option A vs option B or in-tier vs out-of-tier, can interleave line-by-line in the extracted text. Fragments of adjacent cells alternate, and one cell's text can even land mid-sentence inside a neighboring column. According to the skill, the values usually survive extraction. What can become ambiguous is which column a given value belongs to, so an in-tier figure may be hard to tell from the out-of-tier figure beside it.